**Upgrade note: changing the model behind an MCP-connected agent**

A team whose Claude Managed Agents agent ran on claude-opus-4-6 wanted to try claude-opus-5-6 with the same Model Context Protocol (MCP) server. The MCP connector, which links agents to remote MCP servers, supports both models. The new agent is created in Python like this:

```python
agent = client.beta.agents.create(
    name="GitHub Assistant",
    model="claude-opus-5-6",
    mcp_servers=[
        {"type": "url", "name": "github",
         "url": "https://api.githubcopilot.com/mcp/"},
    ],
    tools=[
        {"type": "agent_toolset_20260401"},
        {"type": "mcp_toolset", "mcp_server_name": "github"},
    ],
)
```

The `tools` list holds the built-in agent toolset alongside the toolset for the GitHub server.

Before changing `model`, confirm that the target is one the connector supports.

| Family | Claude 4-series | Other supported models |
| --- | --- | --- |
| Opus | claude-opus-4-8, claude-opus-4-7, claude-opus-4-6, claude-opus-4-5-20251101 | claude-opus-5-6, claude-opus-5-5, claude-opus-5 |
| Sonnet | claude-sonnet-4-6 | claude-sonnet-5-6, claude-sonnet-5-5, claude-sonnet-5 |
| Haiku | claude-haiku-4-5-20251001 | claude-haiku-5-5 |
| Fable | none | claude-fable-5-2, claude-fable-5-1, claude-fable-5 |
| Mythos | none | claude-mythos-5-2, claude-mythos-5-1, claude-mythos-5, claude-mythos-preview |

Two of the identifiers carry a date suffix, claude-opus-4-5-20251101 and claude-haiku-4-5-20251001, so copy them in full.

The platform matters too. The connector is a beta feature whose beta header is `managed-agents-2026-04-01`, and it is in beta on the Claude API, on Claude Platform on AWS, on Claude Models on Google Cloud (Anthropic managed) and on Amazon Bedrock. Teams on Amazon Bedrock should not copy the server URL above as is: AgentCore Gateways replace server URLs on that platform, and its default permission policy differs.